Capturing a plan programmatically is easiest when the whole plan appears in the agent's reply with clear boundaries. For a Claude Agent SDK agent in plan mode (`permission_mode="plan"` in Python), the Claude Cookbook's chief of staff notebook, configured for `claude-opus-5-5`, pursues this through its prompt. File-saving tools are forbidden, although a Write tool call can happen anyway, and the boundaries are `<plan> </plan>` XML tags:

```text
- The plan content MUST appear directly in your response between the XML tags
- Do NOT use Write, Edit, or any file-saving tools
```